The link from `ant beta:sessions connect --web` comes with two restrictions. This command of Anthropic's `ant` CLI serves the Console's viewer for a Claude Managed Agents session locally, and the URL it prints works for one opening, which has to happen within two minutes. A tab that already loaded the viewer can be reloaded without trouble. Any other place, such as a different browser, needs a new link, and rerunning the command produces it.